Getting an artifact version's full text from a terminal takes one curl command against the Claude API's Compliance API. Set the shell variable `ARTIFACT_VERSION_ID` to the version's ID and `ANTHROPIC_COMPLIANCE_API_KEY` to the API key, then run:

```bash
curl https://api.anthropic.com/v1/compliance/apps/artifacts/$ARTIFACT_VERSION_ID/content \
    -H 'anthropic-version: 2026-10-21' \
    -H "Authorization: Bearer $ANTHROPIC_COMPLIANCE_API_KEY"
```

The command issues a GET request with two headers, one for the API version and one for authorization. The endpoint it reaches is Download artifact content.